# Migration note: moving laptop scripts from an API key to a CLI sign-in

**Scope.** This change covers scripts that developers run against the Claude API on their own machines, where signing in with the `ant` CLI is the recommended authentication. It does not cover CI jobs or servers with an identity provider, which should use Workload Identity Federation.

**cURL scripts: one header changes.** Today's key-based call to the Messages API looks like this:

```bash
curl https://api.anthropic.com/v1/messages \
  -H "content-type: application/json" \
  -H "x-api-key: $ANTHROPIC_API_KEY" \
  -H "anthropic-version: 2026-10-21" \
  -d '{
    "model": "claude-opus-5-6",
    "max_tokens": 1000,
    "messages": [{"role": "user", "content": "Write a haiku about tides."}]
  }'
```

After running `ant auth login`, drop the `x-api-key` line and send the sign-in's access token as a bearer token:

```bash
curl https://api.anthropic.com/v1/messages \
  -H "content-type: application/json" \
  -H "Authorization: Bearer $(ant auth print-credentials --access-token)" \
  -H "anthropic-version: 2026-10-21" \
  -d '{
    "model": "claude-opus-5-6",
    "max_tokens": 1000,
    "messages": [{"role": "user", "content": "Write a haiku about tides."}]
  }'
```

Both versions `POST` to the same URL with the same body, and both keep the `content-type` and `anthropic-version` headers.

**SDK programs and `ant` commands: no header to write.** An Anthropic SDK and the CLI use the signed-in credentials automatically. The exception is a shell in which `ANTHROPIC_API_KEY` is still set, since the sign-in is used only while that variable is absent. Finishing the migration therefore includes removing the variable from each developer's environment.